Read, modify, write back: this cycle needs a check when several writers share a Claude Managed Agents memory store (public beta, a collection of text files called memories). The check is an object with a `type` key, whose only supported value is `content_sha256`, and a `content_sha256` key holding the hash from the read. In the Python SDK, with `new_text` as the edited content:

```python
client.beta.memory_stores.memories.update(
    mem.id,
    memory_store_id=store.id,
    content=new_text,
    precondition={"type": "content_sha256", "content_sha256": mem.content_sha256},
)
```

That object goes in `precondition`, the optimistic concurrency parameter, and a hash that differs yields `409 memory_precondition_failed_error`.